**Code review: a pre-flight token check for a Claude tool request**

A teammate submitted this Python SDK code, which asks Claude's token counting endpoint (`messages/count_tokens`) for the input tokens of a request before sending it.

```python
import anthropic

client = anthropic.Anthropic()

response = client.messages.count_tokens(
    model="claude-opus-5-6",
    tools=[
        {
            "name": "get_weather",
            "description": "Get the current weather in a given location",
            "input_schema": {
                "type": "object",
                "properties": {
                    "location": {
                        "type": "string",
                        "description": "The city and state, e.g. San Francisco, CA",
                    }
                },
                "required": ["location"],
            },
        }
    ],
    messages=[{"role": "user", "content": "What's the weather like in San Francisco?"}],
)

print(response.json())
```

**The request shape is right.** The endpoint accepts the structured inputs of message creation, including system prompts, tools, images and PDFs, and returns a total in `input_tokens`. This client tool has the `name`, `description` and `input_schema` of a definition, and the call prints `{ "input_tokens": 403 }` on `claude-opus-5-6`.

**The pull request description calls the count "exactly what we will be billed for."** Please reword it. The count may contain tokens that Anthropic inserts automatically for system optimizations, and those are not charged. Only our content is billed.

**The follow-up plan to add the advisor tool needs a caveat.** The endpoint supports that tool, but the number it returns then spans only the first sampling call of the executor.

**Keep the `model` value equal to the production model.** Claude 4.7 and later models and Claude Mythos Preview tokenize the same text into roughly 30 percent more tokens than earlier models, depending on content and workload shape. Counts saved from an earlier model should be measured again.